**I'm new to computer use with Claude. I see two tools that both seem to take screenshots. What's the difference?**

Those are `screenshot` and `zoom`, both members of the computer toolset in the Claude API's beta Messages reference. They differ in how much they capture. The `screenshot` tool, with input type `BetaComputerScreenshotInput`, takes a screenshot of the screen, and its input lists no fields. The `zoom` tool, with input type `BetaComputerZoomInput`, captures only a specified rectangle, which is passed in a `region` array of four numbers (x0, y0, x1, y1). One shows the screen itself; the other shows a chosen part of it.